Cut or refuse: a search tool handled queries longer than 120 characters one way in each of two sets of runs, three per model per set. With cutting at the last whole word, Claude Fable 5.2 at `high` effort finished 0.9 points behind Claude Opus 5.5 (95% interval 1.0 above to 2.7 below); with refusal, 1.9 behind. On the 43 shared tasks that 1.0-point shift (0.8 smaller to 2.8 larger) was not measurable. Anthropic ran these DeepResearch Bench II follow-ups on November 6 and 7, 2026, after 57% to 59% of Fable 5.2's searches had been cut.